Someone browsing the Claude marketplace for portfolio analysis can look under the Finance or Finances category, and both labels lead to a plugin built around 50 functions for analysing investment portfolios. Those functions range from portfolio optimisation to performance attribution and factor models. The plugin that offers this set of 50 is named Pyvar Portfolio Analytics.